A city's IT lead, Priya, has two systems to link to Claude. The policy search service is for every employee, while the permit-tracking tool matters only to building inspectors. She wonders how to give each system a different audience.

Claude for Government decides this by where she adds each connector, which is a link between Claude and a service's Model Context Protocol (MCP) server. A connector reaches the people whose settings are being edited when it is added: everyone in the tenant, everyone in an organization, or the members of one directory group. Priya adds policy search while editing the tenant's settings and permit tracking while editing the inspectors' group settings. At any level, the connector goes only to the products she selects, with the tool policy she sets. A group connector can miss some members, because only one group's settings apply to each person.